A pooled group budget (beta, Claude Enterprise plans) is a group's shared monthly amount, and its starting value should come from last month's actual spend, not an estimate. A good starting point is about three times last month's group spend for the pool, and about three times the top spender's spend for the member monthly limit. Editing limits for a group suggests these numbers automatically. To verify them in Analytics, filter the members table to the group and add up the spend, then sort by spend and read the first row for the top spender.